Priya runs a small agency that builds desktop tools, and a client wants a Windows app where people in a video meeting can type to each other and see replies. She already works with Claude and wants it to have worked material on the subject.

The partner-built Zoom plugin in the GitHub repository anthropics/knowledge-work-plugins fits this job. It is a Claude plugin for planning, building and debugging Zoom integrations, and its directory is installed as a local Claude plugin. Inside its meeting-sdk skill is a Windows example in C++, at `skills/meeting-sdk/windows/examples/chat.md`, on sending and receiving meeting chat messages with the Zoom Meeting SDK. The example starts with a chat event listener class, then initializes the chat controller, then builds and sends messages. The full path in the repository begins with `partner-built/zoom-plugin/`.